**Q: I saved an internal help contact for our Claude Team organization an hour ago, and the help desk still hasn't received a verification message. Did it fail?**

The missing message isn't a sign of failure. No confirmation email is sent when a Primary Owner or Owner sets an internal help contact on a Claude Team or Enterprise plan, so the help desk has nothing to wait for or click.

Because of that, check the address yourself before you save: it's what members see in Settings > Account when they need help with access, seats, or features your organization manages. Since yours is already saved, reread it in the Internal help contact section. If there's a typo, correct the field and save again.